A freelance developer named Tomás is wiring up a Zoom chat integration for a tutoring business. He stored a single Zoom address in his config file and reused it both for sending users to approve the app and for trading the returned code for a token. The flow breaks with a redirect mismatch.

Zoom's OAuth flow relies on two different endpoints, and the Zoom plugin's Team Chat OAuth troubleshooting guide (part of the partner-built zoom-plugin in Anthropic's knowledge-work-plugins repository) says to keep that split correct:

```
authorize:      https://zoom.us/oauth/authorize
token exchange: https://zoom.us/oauth/token
```

The first address is used for authorization, and the second is used for exchanging the code for a token. Tomás replaces his one setting with two, points each step at its own endpoint, and checks that neither request goes to the other's URL.